**Q: I'm new to the claude-for-legal ip-legal plugin. Why does invention-intake need a practice profile at all? What's in there that matters for screening an invention?**

The practice profile is the plugin's `CLAUDE.md` file describing your company's IP practice, and the `/ip-legal:invention-intake` skill draws four things from it. The first is the patent filing strategy, which sets the strategic-value bar. The second is the technology areas of interest, meaning where the company files and where it does not. The third is the filing budget posture, which shapes the recommendation in the output. The fourth is the approval chain: who signs off on a filing decision, and who the invention is routed to if it passes the screen.